The volunteer treasurer of a youth soccer league has heard from another parent that Claude can now work with the league's accounting software. She opens Claude on her laptop and cannot tell where to begin.

What she needs is the Intuit QuickBooks plugin in Claude, which categorizes transactions, reconciles accounts, and manages bills in QuickBooks. A user has to add it, and Anthropic's Claude changelog gives four steps. First she goes to Plugins. There she searches for QuickBooks. From the results she selects the entry named Intuit QuickBooks, and then she clicks Add. The search term is the single word QuickBooks, while the plugin's name includes Intuit. The league is in the US, where the plugin is available on all plans, on web and desktop, so her plan does not keep her from adding it.